Sofia is assembling a lead agent for a publishing house. Her list of helpers includes "Editor", "editor" and a third agent that already manages helpers of its own.

That list breaks the rules for the `agents` roster of a multiagent coordinator in Claude Managed Agents on Amazon Bedrock (beta, `POST /anthropic/v1/agents`). No two entries may name agents with the same name in any letter case. Referenced agents must exist, must not be archived and must not have `multiagent` set, since the depth limit is 1.

The roster has 1 to 20 entries that reference distinct agents. Each is an agent ID string (the most recent version), a versioned `{"type":"agent","id","version"}` reference, or `{"type":"self"}` for recursive self-invocation, allowed at most once.

```json
"multiagent": {
  "type": "coordinator",
  "agents": ["<editor agent ID>", {"type": "self"}]
}
```